**Agent SDK hooks for transformation and approval**

Claude Agent SDK hooks are callback functions that respond to agent events such as tool calls. One thing they can do is transform inputs and outputs, for example by injecting credentials or by redirecting file paths. Another is to require human approval when the agent attempts a sensitive action, with database writes and API calls being typical cases.